Half the code in a sports-league scheduling bot is plumbing. It receives Claude's request to act on a field-reservation site, decides whether to allow it, forwards it to the browser, and wraps the outcome in the format the Claude API expects. Each new action means more of the same.

The browser and computer toolsets, in beta in Anthropic's Python and TypeScript SDKs, take over that middle layer. The SDK connects Claude to your browser or desktop and does three things for Claude's calls:

1. It runs the checks you configured, such as a URL policy for `navigate` or an approval callback.
2. It sends each call that passes to your driver, the component that operates the browser or desktop.
3. It builds the `tool_result` from what the driver returns.

The scheduling bot's developer supplies the driver and chooses the checks, and the SDK assembles the results.